Dana manages releases for an iOS app that hosts book club sessions over Zoom. An update ships next week, and she is writing the review checklist for what happens when a user exits a call, plus anything to verify about versions.

The fifth check of the Meeting SDK iOS preflight runbook, in the partner-built Zoom plugin for Claude, is about cleanup and upgrade posture. On cleanup it has two items: leave the meeting and release SDK resources cleanly, and remove listeners and subscriptions during component or app teardown. On upgrades it has one: re-check quarterly version enforcement windows before release updates.

Dana can turn these into three lines on her checklist. Reviewers confirm the exit path frees SDK resources, confirm teardown removes every listener and subscription, and look again at the enforcement windows before this update goes out.